**I assumed that once a Zoom WebSocket event subscription is saved it's locked in, or at least that edits take a while to apply. True?**

Neither is the case, according to the WebSockets event reference in the Zoom plugin, a partner-built Claude plugin in Anthropic's knowledge-work-plugins repository. Its note on the matter reads: "You can modify subscriptions at any time. Changes take effect immediately." The subscription is the set of events checked in your Zoom Marketplace app under Feature → Event Subscriptions. You could start with only `meeting.started` and `meeting.ended`, then return later, check `recording.completed` as well, and save, with the change applying straight away.